A freelance copywriter worries that generated emails will sound nothing like his client, a playful pet-supply company. How tone gets chosen is spelled out in the email-sequence skill, part of the Marketing plugin in Anthropic's knowledge-work-plugins repository, and it depends on whether a brand voice is configured in local settings. If one is configured, the skill tells Claude to apply it automatically and inform the user. If none is configured, Claude is to ask: "Do you have brand voice guidelines I should follow? If not, I'll use a clear, conversational professional tone." The copywriter has two ways to get the client's voice into the drafts: have it configured in local settings, or share the guidelines when asked. Without either, the fallback is that clear, conversational professional tone.